**Claude Opus 5 is supposed to allow forced tool calls, yet my request errors. It also has `thinking: {type: "enabled"}`. Related?**

Yes, that combination returns an error. `thinking: {type: "enabled"}` is manual extended thinking, and the Claude API doesn't accept it together with forced tool use, meaning a `tool_choice` type of `tool` or `any`.

Adaptive thinking is different: on models that accept forced tool use, Claude Opus 5 among them, the two work together. Note that Claude skips thinking on a forced response, so it contains no `thinking` block.

This distinction doesn't help on Claude Fable 5.2 and 5.1, Claude Mythos 5.2 and 5.1, Claude Opus 5.6 and 5.5, or Claude Sonnet 5.6 and 5.5. Those models return a 400 error for forced tool use under any thinking setting.